A student has written his first Claude Code add-on and is afraid that a bug in it will crash his session or run a migration command twice.

Neither happens. In Claude Code, a mod's hook (an event handler) that fails doesn't break the session. A failure means the hook throws, times out, or returns a result of the wrong shape. For a hook with no `.catch` handler, the outcome turns on whether it had called `next`, the function that passes the event along the chain:

- **Failed before calling `next`:** Claude Code skips the hook, and the next handler runs in its place.
- **Failed after `next` resolved:** that result stands, and nothing runs a second time.

One consequence matters if his hook is meant to block commands: a skipped hook blocks nothing. Attaching a `.catch` error handler lets him decide what happens instead.